A software engineer has been asked to set up GPUs for a protein-design trial run. He has no immunology background and wants to understand what molecule the designs are meant to stick to, and why only one part of it matters.

In the Binder Gauntlet sample, part of Anthropic's life-sciences repository, the target is human PD-L1. The name stands for programmed death ligand 1, and its gene is *CD274*. PD-L1 is the immune-checkpoint ligand that several approved antibody drugs block. Its receptor is PD-1, and the face that PD-1 engages lies on PD-L1's N-terminal IgV domain. That domain, residues 18–132 of UniProt Q9NZQ7, is the construct the sample designs against, and the binding site is chosen from the footprint that PD-1 leaves on it in PDB entry 4ZQK.